**I'm writing an exhaustive handler for grading results in Claude Managed Agents. What does the finishing event carry, and which verdicts do I need to cover?**

The event is `span.outcome_evaluation_end`, which signals in Managed Agents (beta) that the grader finished one iteration of an outcome, meaning a task scored against your rubric. It carries `outcome_evaluation_start_id`, `outcome_id`, `iteration`, `result`, `explanation` and `usage`.

Branch on `result`, because it drives what happens next. There are five values:

- `satisfied`
- `needs_revision`
- `max_iterations_reached`
- `failed`
- `interrupted`

An end event closes one iteration, not necessarily the whole outcome. With `needs_revision` the agent starts another iteration, while the other four values are terminal for that outcome.